Thinking blocks from Claude Fable 5.2 hold the reasoning that the model produced in a conversation, and most other models can't read them. This limit matters for any router or fallback that moves a conversation from one model to another. When migrating to Claude Fable 5.2, go through those model switches and check which of them keep the reasoning. A switch back to Claude Fable 5.1, for example, drops the Claude Fable 5.2 thinking blocks without an error.